**Six example playgrounds compared**

The Playground plugin for Claude Code, in the GitHub repository anthropics/claude-plugins-official, generates playgrounds: self-contained HTML explorers with controls, a live preview and a copyable prompt. Its playground skill has a data-explorer template (`plugins/playground/skills/playground/templates/data-explorer.md`) for playgrounds about data queries, APIs, pipelines or structured configuration. The template lists six example topics, each with the elements it would contain.

| Example topic | Elements listed |
|---|---|
| SQL query builder | tables, joins, filters, group by, order by, limit |
| GraphQL query builder | type selection, field picker, nested resolvers |
| API endpoint designer | routes, methods, request/response field builder |
| Data transformation pipeline | source → filter → map → aggregate → output |
| Regex builder | sample strings, match groups, live highlight |
| Cron schedule builder | visual timeline, interval, day toggles |

Two of the six build queries, and they are described in different terms. The SQL builder is organized around clauses, while the GraphQL builder is organized around types, fields and nested resolvers. The regex builder is the example that lists a live highlight, and the cron schedule builder is the one that lists a visual timeline.

The data transformation pipeline is the only topic written as a sequence of stages. For pipeline-style playgrounds, the template gives a specific preview instruction: render a horizontal or vertical flow diagram, using positioned divs with arrow connectors.